Tab 7 of the datapack-builder skill's standard workbook is Market Analysis, which supplies industry context and competitive positioning. The skill, part of Anthropic's Investment Banking plugin, lists its contents as market size and growth trends, a competitive landscape overview, market share analysis, industry benchmarks and peer comparisons, and the regulatory environment if relevant. The format mixes narrative text with tables, and Claude is told to cite sources for market data.